**`IZoomSDKAudioRawDataDelegate` callbacks**

`IZoomSDKAudioRawDataDelegate` is the interface that receives raw audio in the Zoom Meeting SDK for Windows. Its `onMixedAudioRawDataReceived(AudioRawData* data)` callback delivers PCM audio mixed from all participants, while `onOneWayAudioRawDataReceived(AudioRawData* data, uint32_t node_id)` delivers audio from one specific participant. In the example from the partner-built Zoom plugin for Claude, the mixed callback appends `data->GetBuffer()`, with length `data->GetBufferLen()`, to the binary file `audio.pcm`.

```cpp
void onMixedAudioRawDataReceived(AudioRawData* data) override {
    std::ofstream pcmFile("audio.pcm", std::ios::binary | std::ios::app);
    pcmFile.write((char*)data->GetBuffer(), data->GetBufferLen());
    pcmFile.close();
}

void onOneWayAudioRawDataReceived(AudioRawData* data, uint32_t node_id) override {
    // Process audio from specific participant
}
```